Omar is benchmarking several Claude models for a customer-email classifier. To keep things fair, he changes only the model string between runs and leaves every other setting untouched.

Leaving settings alone does not guarantee a like-for-like comparison. The Claude API's `effort` parameter scales how many thinking and tool-use tokens a model spends, and its default level differs by model. On the Opus and Sonnet models used in the Claude Cookbook's cost optimization guide of August 9, 2026, the default is `high`, but that value should not be assumed for other models.

Omar should set `effort` explicitly at each step of the comparison rather than rely on the default, so that every result belongs to a known model and level, such as Sonnet at `medium`. Haiku 4.5 is the exception in his list, since it does not take an `effort` parameter.